Running inside the sandbox stopped being enough for a Bash command to be auto-approved in version 0.3.325 of the Claude Agent SDK for TypeScript. The release altered the `sandbox` option and made automatic approval something that the app must ask for. A developer who finds that sandboxed commands are no longer approved on their own after the upgrade can restore the earlier behavior with one setting:

```ts
autoAllowBashIfSandboxed: true
```